**Briefing: the Acme Insurance sample manual in claude-cookbooks**

Anthropic's claude-cookbooks repository on GitHub, a collection of code and guides for developers building with Claude, contains a file at `cost_optimization/assets/policy_manual.md`. It is written as an internal auto claims adjudication manual, meaning a rulebook for deciding and paying car insurance claims, and it belongs to Acme Insurance, a made-up company. Every threshold, cap, deadline and code in it is sample data, and none of it describes real insurance rules.

Section 3 of the manual, "Payout Calculation Rules," sets out how the fictional insurer works out what it pays. Its later subsections cover these topics:

- **Total loss threshold (3.5):** when a vehicle counts as totaled.
- **Replacement cost versus actual cash value (3.6):** actual cash value (ACV) is replacement cost minus depreciation, while endorsement COV-RCV pays for a new vehicle of the same make and model without depreciation, on total losses only.
- **Supplement handling (3.7):** additional damage found after teardown.
- **Subrogation and recovery (3.8):** pursuing the other party's carrier for money paid out.
- **Salvage and towing (3.9):** towing, storage charges and assignment to a salvage vendor.
- **Diminished value (3.10):** not covered for first-party claims under collision or comprehensive.

Section 4, "Exclusions & Denial Codes," follows with a table of twelve invented codes, EXCL-01 through EXCL-12. Each row gives the exclusion, a policy form reference and notes. EXCL-02, for example, covers racing or speed contests, cites PP-00-01 §A.12, and notes that track-day events are excluded even if "non-competitive." The manual requires every denial to cite the applicable code and quote the controlling policy language in the denial letter.